**Do `role: "system"` messages that I append partway through a chat need saving, or can I treat them as throwaway?**

Save them. They belong to the history that Claude API preserved thinking verifies before each replayed `thinking` block, so persist them with the transcript and replay them verbatim.

Two mistakes are diagnosed under the patterns `system_block_rerendered` and `system_blocks_stripped`: re-rendering one of these messages in place, and dropping several. The second happens, for example, when a sub-agent's transcript is replayed without its system messages. A request diff shows `messages[i] (system) changed` or `removed`. If either pattern turns up, check first whether your transcript store keeps system messages at all.